Taking over a grant-writing product from a colleague, a developer retrieves two agents and notices that their delegation settings look different: one says `coordinator`, the other has a dated type name. The question is which shape a third agent should use.

For Claude Managed Agents (beta, header `managed-agents-2026-04-01`), the `multiagent` field of an agent is shaped `{type: "multiagent_20261001", workflows?, subagents?, advisor?}`. All three members are optional, and each one is written as `{type: "enabled"}` or `{type: "disabled"}`. The `coordinator` type is the older one, and an existing agent can still carry it, which explains the mismatch. The new agent takes the `multiagent_20261001` shape:

```json
{
  "name": "Grant drafter",
  "model": "claude-opus-5-6",
  "multiagent": {
    "type": "multiagent_20261001",
    "subagents": { "type": "enabled" },
    "workflows": { "type": "disabled" }
  }
}
```

Code that reads existing agents should expect either type.